**Q: My editor suggests `systemTools` on the context usage type in the Python Agent SDK, but it never shows up in real responses. Am I missing a setting?**

Its absence is expected. `ContextUsageResponse`, returned by `ClaudeSDKClient.get_context_usage()`, declares `deferredBuiltinTools`, `systemTools` and `systemPromptSections` as optional keys, and all three are absent from the response. Don't build logic that depends on them.

The other optional keys are `autoCompactThreshold` (an `int`), `slashCommands`, `skills` (skill usage with a frontmatter breakdown), `messageBreakdown` (message tokens by type) and `apiUsage`. These are marked `NotRequired`, so read them with `.get()`:

```python
def extras(usage):  # a ContextUsageResponse
    return usage.get("autoCompactThreshold"), usage.get("messageBreakdown")
```